**How `sshHostAllowlist` handles SSH aliases and jump hosts**

`sshHostAllowlist` entries in Claude Desktop on third-party (3P) are compared with the `HostName` that the device's `~/.ssh/config` gives for the host that the user entered. If the file has no entry for that host, or it can't be evaluated, Claude Desktop compares the entered host itself. Administrators therefore put in the list the hostnames that aliases resolve to. Any jump hosts that an SSH remote session passes through have to match an entry too. The feature requires Claude Desktop 1.40609.0 or later.